**Q: We'd like to reuse our live production workspace for EFS. Once Access Transparency has been on for a couple of hours, everything in there is covered, right?**

Not necessarily. When you turn on Enterprise Frontier Safeguards (EFS) for an existing Claude Platform workspace that carries traffic, some requests can remain outside Access Transparency for as long as they're kept. Access Transparency is the feature that records when Anthropic personnel access covered data, and EFS turns it on permanently for the workspace. You may be thinking of the period of up to 2 hours in which it might record nothing after turning on. The gap for those requests lasts as long as their retention does, so waiting 2 hours doesn't close it.